**Q: My Python code calls `r.http_response.json()` on raw responses from the `anthropic` SDK. Must I rewrite that for 1.x, and is there a shorter way?**

You can leave it alone: going through `r.http_response` still works in 1.x. In 0.x it was the only route to JSON decoding and the body iterators on a `.with_raw_response` result. The 1.x classes, `APIResponse` and `AsyncAPIResponse`, put `json()`, `iter_bytes()`, `iter_text()` and `iter_lines()` on the response itself, so a shorter form exists.

```python
# sync client (APIResponse)
data = r.json()

# async client (AsyncAPIResponse)
data = await r.json()
async for chunk in r.iter_bytes():
    ...
```

On an async client, `json()` is awaited and the iterators are consumed with `async for`.